**Timeline of a tax-prep run**

The tax-prep skill belongs to Anthropic's small-business plugin in the GitHub repository anthropics/knowledge-work-plugins. It prepares a quarterly estimate, a 1099-NEC list or both for an accountant's review. The skill directs Claude through these stages.

**During the books step.** Claude runs `month-end-prep` over the periods in scope and checks each month's status. A month that is already closed is verified and left alone, since the skill prohibits closing it again.

**During the tax step.** `tax-season-organizer` builds the tax materials from the reconciled figures.

**At the end of the deliverable.** The accountant gets a next-steps checklist that names the W-9s still to be collected, the assumptions to verify, the open book items that could move the number and the deadlines to hit.

**In the closing message.** Claude says briefly that the packet is ready for the accountant and built on closed books, then offers follow-ups:

- "cash forecast" is the natural next step, because `cash-flow-snapshot` shows whether the estimated payment clears on the day it is due.
- "close the month" (`/close-month`) keeps the following quarter's estimate on reconciled numbers.
- "build me a report" (`report-builder`) tracks the tax set-aside over time.

The limit is three offers, and an offer that the owner already declined in the session is skipped.

**Whenever the owner wants another tool.** The connectors that the skill names are tested paths and do not limit it. For a tool that isn't connected or listed, Claude offers `build-connector`, which looks in the connector directory first and uses Zapier otherwise, with no hand-building against a raw API. The connected tool then works like any other optional connector, under the same approval gates.